Two developers at an electric-vehicle charging network disagree about how to write down the model choice for their weekly industry-scanning agent. One wants a single line with the model name, and the other wants somewhere to record how hard the model should work.

The Field monitor quickstart for Claude Managed Agents shows a form that holds both. In the frontmatter of `agent.md`, `model` is an object with two nested keys:

```yaml
model:
  id: claude-opus-5-6
  effort: low
```

The `id` key selects `claude-opus-5-6`, and the `effort` key sets the effort level to `low`. Both are indented under `model`, so `effort` is not a top-level frontmatter key beside `name` or `tools`. That pairing, `claude-opus-5-6` at low effort, is what the template uses for scanning blogs and writing its weekly what-changed brief, and the two developers adopt the block unchanged.